Two department heads at a subscription publisher arrive at a meeting with different churn numbers, each calculated a slightly different way. The head of data wants new dashboards to start from the definition that her team approved.

Certified queries, a beta feature of Claude Data, address this. They are the official queries that a data team has approved, and Claude can reuse them when it builds new dashboards. Charts built on certified queries carry a badge, so a department head can see which charts rest on approved logic. To check a number, he clicks it or opens the data sidebar. Certified queries are on by default on Team plans and off by default on Enterprise plans.